The MCP Server Card Working Group has two Leads. David Soria Parra of Anthropic (GitHub handle @dsp-ant) and Sam Morrow Drums of GitHub (@SamMorrowDrums) each serve a 6-month term that ends Aug 14, 2026. The membership table of this Model Context Protocol group also lists Tadas Antanavicius (@tadasant) at the level of WG Member.